Structured outputs are available with both the Claude Mythos and the Claude Fable families on Claude Platform. For Fable, the supported IDs are `claude-fable-5`, `claude-fable-5-1` and `claude-fable-5-2`. For Mythos, they are `claude-mythos-preview`, `claude-mythos-5`, `claude-mythos-5-1` and `claude-mythos-5-2`. With any of these seven models, the feature makes the response follow the JSON schema that came with the request.